**Q: No evals here. Can I still use `/claude-api hillclimb` to speed up my Claude prompt?**

Build the eval first. The `hillclimb` subcommand tries prompt wordings against your project's eval, so it depends on having one that runs. `/claude-api build-eval` helps you create it.

You aren't stuck in the meantime. With `/claude-api latency-optimize`, profiling where the time goes, listing options and proposing diffs all work without an eval. Calling a change a win does require one, so any timings carry the label "quality not checked". If building an eval isn't possible right now, use the cheapest check you would accept, such as comparing old and new outputs side by side. Shipping an unchecked change is your decision, and the label travels with the diff, the report and any commit message.